Screen 4 of the invention-intake skill, in the ip-legal plugin of Anthropic's claude-for-legal repository, is titled "Public disclosure / bar dates." It asks whether the invention has been disclosed, sold, offered for sale or publicly used. The skill calls this its most time-sensitive screen, since the answer can kill patentability absolutely or start a clock that cannot be stopped.